The SDK tool runner, which can run the agentic loop for the beta browser toolset in Python and TypeScript, handles skipped calls for you. When a browser call fails, that toolset's later calls in the turn aren't run, and the runner answers each one with a `tool_result` that carries `is_error`, the call's `toolset_name`, and the required text "Not executed: an earlier action in this turn failed." A loop written by hand must send this same answer.